A junior analyst has been asked to review the monthly marketing write-up before it goes out, and he wants to know what order the parts should come in so he can check that nothing is missing.

Reports from the `performance-report` skill in Anthropic's Marketing plugin (knowledge-work-plugins repository) follow a numbered structure. The first seven sections, in order, are:

1. Executive Summary
2. Key Metrics Dashboard
3. Trend Analysis
4. What Worked
5. What Needs Improvement
6. Insights and Observations
7. Recommendations

The report opens with the short overview and the table of numbers, moves to trends, then sets out wins before weak spots. Observations come next, and Recommendations follows them. The analyst can run down this list against the draft, confirming for example that What Worked appears ahead of What Needs Improvement.